**Q: What's Quartr meant for, and what does it claim about quality?**

Quartr's listing in the Claude marketplace names three uses for which it presents Quartr as ideal: financial research, investment analysis, and building data-driven workflows on institutional-grade public company data. On quality, the listing claims "Best-in-class reliability and timeliness." That phrase is Quartr's own statement about its service, and the listing gives no benchmark or comparison figures alongside it. The timeliness claim sits next to Quartr's description of its data as delivered in real time, covering items such as earnings calls, filings and slide presentations from public companies across 65+ markets.